The Delete chat compliance endpoint of the Claude API, `DELETE /v1/compliance/apps/chats/{claude_chat_id}`, starts by deleting the chat's remote sessions, before it permanently deletes the chat itself. If the removal of those remote sessions cannot be confirmed, the endpoint answers with HTTP status 503 and the error code `chat_delete_remote_sessions_unconfirmed`. The chat is left unchanged in that case.